A fantasy football app saves each suggested lineup through a function that Claude Opus 5 has to call. The developer also built a "how we got here" screen that reads Claude's thinking from the response. Adaptive thinking is on and the requests succeed, yet the screen stays empty.

Nothing is misconfigured. Requiring the call with `tool_choice` type `tool` or `any` is forced tool use, and on the Claude Messages API a forced call makes Claude skip thinking. Models that accept forced tool use, such as Claude Opus 5, allow it together with adaptive thinking, but the response starts with the `tool_use` block and contains no `thinking` block.

The parsing code should therefore not expect one. If thinking before the call matters more, leave `tool_choice` at `auto` and request the tool in the `user` message, then check for a `tool_use` block, since Claude might answer without calling it.